The `web_fetch` tool on Claude Platform does not strictly need a link from the user. If the user names a specific resource, meaning a particular article, README, pricing page or documentation section, a supported model such as `claude-opus-5-6` can still fetch it. One condition applies: the web search tool has to be enabled in addition to web fetch. Claude searches first to locate the resource, and the URL from the search results is then one that web fetch is permitted to retrieve.